Each time its solar-installation quoting assistant gets refused by Claude, the backend tidies up before trying a second model. It strips old thinking blocks from the history and drops two tool definitions that seem unneeded. The developer expects the smaller request to be cheaper.

That cleanup conflicts with fallback credit, the Messages API beta (`fallback-credit-2026-07-01`) that bills already-cached content at the cache read price on a retry. The credit is redeemed by sending the refusal's `fallback_credit_token`, and it requires a matching request. The retry must repeat three things exactly as they were on the refused request: the prompt, the tools, and the thinking blocks.

Keep the original request as sent and reuse it for the retry, addressed to a permitted fallback model within 5 minutes. By default, a token that fails returns a 400 error, so edits made between attempts can cost the user an answer.